`/feedback` in Claude Code sends the transcript and a description to Anthropic, and it also offers to open a prefilled GitHub issue. Sending to Anthropic requires authentication. The command works differently on Amazon Bedrock, Google Cloud's Agent Platform, Microsoft Foundry and other third-party providers, and when no Anthropic credentials are configured: in those cases it saves a local archive, which you can send to your Anthropic account representative.